**What's the Claude token-counting URL on Google Cloud, Anthropic managed? And where does my workspace ID go?**

The workspace ID goes in the URL path, and so does your Google Cloud project. Send a POST request to this address:

```
https://claude.googleapis.com/v1/projects/$ANTHROPIC_GOOGLE_CLOUD_PROJECT/locations/global/workspaces/$ANTHROPIC_GOOGLE_CLOUD_WORKSPACE_ID/invoke/v1/messages/count_tokens
```

Reading from left to right, the project follows `projects/`, the location is `global`, and the workspace ID follows `workspaces/`. After `invoke` comes the usual Claude API path, `/v1/messages/count_tokens`. The call reaches Claude's Token Count API, which tells you how many input tokens a Message contains without creating that Message. This address applies to the Anthropic managed route only. The Google managed route lives on a different host, `aiplatform.googleapis.com`, with a different path.